`Output preference` is the line where Anthropic's Small Business plugin records the format in which a business owner wants documents such as proposals and job posts delivered. It sits inside the `## Business context` block, which is stored in the Cowork session memory directory. The owner sets the value once, during the `smb-onboard` skill. The layout of the block itself is defined in `skills/smb-onboard/reference/onboard-checklist.md`.